Refusal or passage of a Claude Tag request depends on what matches at the first level that Agent Proxy stops on in an Anthropic-hosted environment. A lone allow entry or Bundle credential lets it pass, whereas any matching block entry at that same level refuses it. Because the channel level is checked before the workspace level, a channel Bundle's allow for `api.example.com` takes effect even though the workspace's Bundle blocks that host. This behavior follows from the order of precedence for domain entries, the rules that Claude Enterprise organizations set through the beta Claude Tag API.